**Capping advisor calls for a whole conversation**

*I set `max_uses` thinking it limited the entire session, but the executor keeps calling the advisor on later turns. What parameter am I missing?*

None exists. The Claude Messages API's advisor tool (beta) offers no conversation-level cap, and `max_uses` doesn't span the conversation. Keep your own count of advisor calls in client code, and once it reaches your ceiling, take the advisor tool out of the `tools` array. Earlier `advisor_tool_result` blocks can remain in the history. Keep sending the `advisor-tool-2026-03-01` header, and remove the tool only when no advisor call is pending.

Watch for thinking blocks: if the history has any, the request can get a 400 error unless `thinking.block_binding.prefix_mismatch_behavior` is `"drop_block"`. That beta setting needs the `thinking-binding-controls-2026-08-01` header and belongs on all later requests too.